**Avoiding a process that waits all day for three jobs**

A small real estate firm has an agent that drafts property listings a few times a week. Its developer dislikes keeping a process alive around the clock that asks for work and nearly always finds none.

Claude Managed Agents self-hosted sandboxes (beta) offer a webhook-triggered worker for this case. A worker claims sessions from the queue on your own infrastructure. In this pattern, it takes the form of a handler that wakes when the `session.status_run_started` event fires and only then starts polling. No idle poller runs between listings.

The cost is reachability: you need a webhook endpoint that Anthropic can reach. In the Claude Console, she defines an endpoint that listens for `session.status_run_started`, and she exports `ANTHROPIC_WEBHOOK_SIGNING_KEY` so the handler can verify incoming payloads. She writes the handler with the Python, TypeScript, or Go SDK, because the `ant` CLI worker doesn't support webhook triggering.